**I'd love plainer output with no markdown symbols. But if a hook rewrites Claude's messages, won't that change the conversation history Claude works from?**

It won't. Claude Code's `MessageDisplay` hook, which runs as assistant text streams, suits this job: it is meant for stripping markdown for a minimal display, or for transforming the text an Agent SDK application shows its users. The hook returns `displayContent` as the replacement.

That replacement changes only what is rendered on screen. The transcript keeps the original text, and so does what Claude sees, so your reformatting never feeds back into the conversation. Verbose mode also shows the original, which lets you compare it with your hook's version.